An S3 administrator might want to add an expiry rule or change event notifications on the bucket that receives Safety Cases, the investigation requests of Enterprise Frontier Safeguards (beta). Neither is advised for this Case bucket on Amazon S3. An added expiry rule, like a missing required lifecycle rule, causes a failure in **Test setup** or a later check, so don't edit those rules directly. Changing notification settings for alerts isn't recommended by Anthropic. After deployment, the one edit that the setup file permits is setting `ReviewExpiryDays`.